**Does `allowedProviders` behave like the other Claude Code managed keys when we set it both on the machine and from claude.ai?**

Don't assume it does. `allowedProviders` has a rule of its own for how a list set on the machine combines with a server-managed list, meaning one delivered from claude.ai as server-managed settings. That rule is given in the Scope note of the key's entry in the Claude Code settings reference, and it's worth reading before you deploy both lists.

For context, the default `"first-wins"` behavior reads most keys from the one managed source Claude Code selects, with a group of cross-source keys read from every admin source. `allowedProviders` requires Claude Code v2.1.285 or later, so check client versions too.